Once an edit of interview footage exists, a user may want either a rendered video file or a timeline to keep working on. Rendering an MP4 covers the first need. For the second, the timeline can be exported to Final Cut Pro, DaVinci Resolve or Premiere. These output options are the ones named in the Claude marketplace listing for the Eddie AI plugin.